**What are `org_limit` and `source` on workspace limits? Can `org_limit` be missing a number?**

In the default, overrides-only response from `/v1/organizations/workspaces/{workspace_id}/rate_limits` in Claude's Rate Limits API, each limiter has four fields:

```json
{
  "type": "requests_per_minute",
  "value": 1000,
  "org_limit": 4000,
  "source": { "type": "workspace" }
}
```

`type` names the limiter, and `value` is the workspace's override. `org_limit` gives the organization's setting for that same limiter so you can compare the two; here the workspace has 1000 requests per minute against the organization's 4000. It is `null` when the organization has no configured limit of that type, so handle that case before doing arithmetic. `source` states where `value` came from, and in this default mode it is always `{"type": "workspace"}`.